**A common mistake: treating Claude Opus 5.5 to Claude Opus 5.6 as a one-line change**

The shortcut is tempting. Claude Opus 5.6 has the same prices as Claude Opus 5.5, and settings for thinking and tool choice carry over. A developer with Messages API code might therefore swap in `claude-opus-5-6` and deploy straight to production.

That skips steps that apply to every starting model, Claude Opus 5.5 included. A request that works today can return a 400 error on Claude Opus 5.6 when only the model ID changes.

**What the shortcut misses**

- *Prompts.* They need a review even across this small version gap. Anthropic's "Prompting Claude Opus 5.6" page describes what to change in them. Where the review changes `system`, apply the change in new conversations.
- *Refusals.* The application needs a plan for them, along with a fallback that has been set up.
- *Testing.* The final checklist item is to run the migrated code in a development environment before production traffic switches.
- *Traffic.* On the Claude API, heavy traffic should shift to Claude Opus 5.6 gradually.

**A better sequence**

Start with the two checks recommended first for Claude Opus 5.5 users: the data retention requirement, and whether the code edits earlier turns. Update the model ID, review the prompts, put the refusal plan and fallback in place, and work through the other items listed for Claude Opus 5.5. Test the result in development, then move production traffic, in stages if it is heavy.

Claude Managed Agents users follow separate steps for moving an agent to a new model.